A technical writer named Oluwaseun is labeling an architecture diagram for new hires. One arrow runs from the company's outbound gateway to Anthropic each time a Claude Code session fetches something, and he doesn't know what to write on it.

That arrow is a check from the self-hosted Agent Proxy: a description of a session's HTTP or HTTPS request that the proxy sends to Anthropic before forwarding the request. For a single request, the check carries request details, including the method, scheme, host, port, path, and content length, among other details. It also carries a random request ID and the features the proxy supports. If a session sends a `GET` to an internal package server, Anthropic learns the method, the server's host and port, and the path requested. Oluwaseun should mark his list as partial, since checks also carry other parts, such as the session's credential.